**Two reasons `methods` can be blank on a Claude Tag rule event**

*I was told a blank `methods` always means the domain entry matches every method. We restricted ours, yet the event shows nothing.*

That rule has an exception. In the Activity Feed's `ccr_agent_proxy_rule_created` and `ccr_agent_proxy_rule_updated` events, `methods` holds the entry's methods and is empty when the entry matches all of them. It is also empty, no matter what changed, for an organization that uses a customer-managed encryption key or couldn't be checked for one. An empty `hosts` on the same event points to that second cause, since that field is cleared too while the IDs remain. Read the domain entry to confirm your restriction. The Claude Tag API is in beta and serves Claude Enterprise organizations only.